**Paying about twice per token for a faster Claude Security scan**

Roughly double the price per token buys a quicker scan on the same model in the Claude Security plugin's GitHub Action. Three parties have to permit it: the provider, the organization's admin, and the model itself, for example Fable 5.2 on the Claude API. If permission is missing, a warning appears in the log and standard speed is used. Failure is possible behind a model gateway or with a model that has lost fast mode. The switch is `fast_mode: true`, off by default, and with the sample's two jobs it speeds the second job's session too.